Kwame maintains data pipelines and wants a stronger model to check the plan before Claude Code touches a migration script. He has combed through his settings for a number that would guarantee that check, or limit how often it happens, and found nothing.

The check comes from the advisor tool, the deprecated Claude Code feature in which the main model (Haiku 5.5 in his session) consults a second, typically stronger model. Claude Code has no setting that caps or forces advisor calls. The control is the prompt. Kwame can ask for a consultation the same way he would request any other tool:

```
consult the advisor before you continue
```

To change the frequency over a whole task, he writes in his instructions that Claude should consult the advisor more often or less often. The decision to call still rests with the main model, because advisor timing is model-driven.